**`validate-bash.sh` and the limits of a hard-coded match**

`validate-bash.sh` is the "before" example for Bash validation in the plugin-dev hook migration guide for Claude Code plugins. It is a command hook script whose whole check is one string comparison:

```bash
if [[ "$command" == *"rm -rf"* ]]; then
  echo "Dangerous command detected" >&2
  exit 2
fi
```

The guide lists five problems with it. The script checks only the exact "rm -rf" pattern, does not catch variations like `rm -fr` or `rm -r -f`, misses other dangerous commands such as `dd` and `mkfs`, has no context awareness and requires bash scripting knowledge.